`AnthropicOkHttpClient.builder().apiKey("your-api-key").build()` creates an Anthropic Java SDK client that authenticates to the Claude API with the key passed in. It is meant for one case only: a specific key must be injected. Everywhere else `AnthropicOkHttpClient.fromEnv()`, which resolves credentials from the environment, is preferred. The string below is a placeholder, and real keys should not be hardcoded.

```java
AnthropicClient client = AnthropicOkHttpClient.builder()
    .apiKey("your-api-key")
    .build();
```